**Is there a difference between stopping a whole Claude Code workflow and killing one agent with `x`, as far as what reruns when I resume?**

Yes. Stopping the entire dynamic workflow run marks no agent as failed; agents that were mid-task simply start over when you resume.

Selecting a single agent in `/workflows` and pressing `x` counts as that agent failing. A failed agent runs again on resume, and completed agents that started after it failed can run again as well. An agent that fails at a usage limit gets the same treatment. So stopping one agent can cause some finished work to repeat, beyond the agent you stopped.